**Do secrets, paging or throttling need rework when a Claude Enterprise client switches analytics endpoints?**

None of the three does. A Claude Enterprise HTTP client that leaves the legacy usage and cost reports for `/analytics/usage` and `/analytics/cost` can keep the key in its secret store, keep the code that handles cursors, and keep pacing requests against the same organization-level rate limit. Its request headers change in one place. Since the Usage and Cost Analytics API is in beta, each call has to carry `anthropic-beta: analytics-usage-cost-2026-08-24`.